**Decision guide: which credential should the Anthropic Terraform provider use on the Claude API?**

The Anthropic Terraform provider (`anthropics/anthropic`, in beta) can authenticate to the Claude API in three ways, and the place where Terraform runs decides which one to pick.

*Is Terraform running in a pipeline?* Use a Workload Identity Federation profile and name it in the `ANTHROPIC_PROFILE` environment variable. The federation environment variables, `ANTHROPIC_FEDERATION_RULE_ID` and its companions, look like an equivalent, but they are not one. `terraform apply` connects twice. Where the API accepts an identity token only once, which is the default on GitHub Actions, the variables fail, while a profile saves the access token so that the second connection can use it.

*Is a person running Terraform at a terminal?* That person signs in with the `ant` CLI:

```sh
ant auth login
```

*Does neither option work?* Only then use an API key. Keep the key, like any token, out of the `provider "anthropic"` block, because a saved Terraform plan would contain it.

One trap applies to both profile-based choices. If `ANTHROPIC_API_KEY` or `ANTHROPIC_AUTH_TOKEN` is exported, it wins over every profile, and nothing announces that it has. A provider block that sets the `profile` argument is the exception. So when you choose a federation profile or a login, check that the job or shell doesn't also export one of those two variables, or else set `profile` in the block.

These rules are for the Claude API. On Claude Platform on AWS and on Claude Models on Google Cloud (Anthropic managed), the provider uses the cloud's credentials and refuses `profile`.